**We're about to make agentic coding the default for our whole engineering department. I assumed Fiona Fung's Code with Claude talk treats the tool itself as the biggest hurdle. Is that right?**

No, the description of her session argues the opposite. Fiona Fung, Leader for Engineering and Product for Claude Code and Cowork, gave a recorded Code with Claude session on running an AI-native engineering org. Its description says that when agentic coding goes from an individual tool to an org-wide default, "the tool isn't the hard part…your processes are." The claim is tied to that particular shift, from individuals using the tool to an entire organization relying on it by default. Accordingly, the session covers how the bottlenecks in review, ownership and hiring changed at Anthropic.